Before an afternoon of sales calls, Tom wants to know which outside services his new Claude plugin reaches and whether each one is ready to use.

The plugin's own page answers that. He opens his plugins list at claude.ai/customize/plugins/yours, selects the plugin, and looks under **Connectors**, where the MCP connectors that give Claude access to external tools and data are listed. A connector can show states such as these:

- **Connected**: it's already connected on his account, and nothing more is needed.
- **Not connected** or **Not added**: he hasn't connected it, or it isn't on his account yet. He adds or connects it from the plugin's page.

On Team and Enterprise plans, an Owner adds the connector for the organization. If Tom can't add it himself, he asks an Owner and then connects it with his own account.